**`ws://` and `wss://` URLs in the example URL policy (Python)**

`ws://` and `wss://` are WebSocket schemes, and the example URL policy for the beta browser toolset refuses both. Its check, `is_allowed()` (TypeScript: `isAllowed()`), accepts only `http` and `https` URLs on listed hosts, plus `about:blank`. A driver that examines WebSocket handshakes therefore rewrites the scheme first, turning `ws://` into `http://` and `wss://` into `https://`:

```python
def websocket_allowed(url: str) -> bool:
    if url.startswith("wss://"):
        url = "https://" + url[len("wss://"):]
    elif url.startswith("ws://"):
        url = "http://" + url[len("ws://"):]
    return is_allowed(url)
```

The example policy is not production grade.